The member endpoints of the Claude Admin API give a Claude Enterprise (claude.ai) organization five operations:

```text
GET    /v1/organizations/users
GET    /v1/organizations/users/{user_id}
POST   /v1/organizations/users/{user_id}
DELETE /v1/organizations/users/{user_id}
POST   /v1/organizations/users/{user_id}/sign_out
```

The first lists members or looks one up by email, and the second reads a single member. The third changes a member's role, and the fourth removes the member. The last, which is in beta, signs a member out everywhere without removing them. Members who hold `owner`, `membership_admin` or `primary_owner` cannot be modified or removed through this API.